A market research firm runs simulated customer interviews in bulk overnight through Message Batches. Each interview has many turns, and an engineer would like to stop uploading the growing transcript every round.

The feature that removes repeated uploads is Message Threads, a beta of the Claude Messages API: a `thread` field lets the server keep a conversation briefly so later requests send only new messages. Message threads are not supported with Message Batches, so the two can't be combined.

The firm has to choose per workload. Interviews that stay in Message Batches leave `thread` out and include the full conversation in each request. Interviews that move to ordinary `POST /v1/messages` calls can use a thread, with the `message-threads-2026-08-12` header on every request, `"thread": {"type": "create"}` first and continue requests afterward. Threads don't change pricing or rate limits, and they expire 5 minutes after the last request.